The virtual-agent skill in the partner-built Zoom plugin, kept in Anthropic's knowledge-work-plugins GitHub repository, ships a reference file at `skills/virtual-agent/references/environment-variables.md`. That file sorts its environment variables into two groups. The first, Web Embed Runtime, covers values such as the Virtual Agent API key and the deployment region. The second, Knowledge Base API Automation, covers the Server-to-Server OAuth credentials and the knowledge base ID. The Zoom plugin is a Claude plugin for planning, building and debugging Zoom integrations.